**Q: I'm new to Zoom RTMS and my integration keeps breaking in different ways. Is there a quick way to go from symptom to cause?**

Yes. The partner-built Zoom Plugin for Claude, in the GitHub repository anthropics/knowledge-work-plugins, includes an RTMS skill whose troubleshooting guide opens with quick diagnostics for five symptoms:

- A failed connection likely means an invalid signature, so check signature generation.
- Duplicate connections likely come from a slow webhook response, so respond 200 immediately.
- Receiving no data suggests a wrong media type, so check the `media_type` bitmask.
- A connection that closes suggests a missing heartbeat, so respond to `msg_type` 12.
- A segmentation fault points to old Node.js, so upgrade to 20.3.0+.

These are likely causes, which makes each one the first thing to check.